Repeating a cached Claude API request with what looks like the same prefix should serve tokens from the prompt cache. When `response.usage.cache_read_input_tokens` in the Python SDK keeps coming back as zero, check four things: whether the system prompt contains a UUID, whether it contains `datetime.now()`, whether `json.dumps()` output goes in unsorted, and whether the tools differ between calls. Each of these alters the prefix and is known as a silent invalidator.

```python
if response.usage.cache_read_input_tokens == 0:
    print("No cache hit on a repeated prefix: audit for a silent invalidator")
```